A recruiter at a staffing firm would like a Friday summary of the week's client appointments recorded in HubSpot: what each was called, when it started and ended, and how it turned out. A colleague in IT offers to script it.

Appointments of this kind are `meetings` objects. The HubSpot CRM API reference in the hubspot plugin of anthropics/claude-tag-plugins gives their key properties as `hs_meeting_title`, `hs_meeting_body`, `hs_meeting_start_time`, `hs_meeting_end_time`, `hs_meeting_outcome` and `hs_timestamp`. Meetings use the generic v3 object endpoints, so the colleague lists them with a comma-separated `properties` parameter:

```
GET /crm/v3/objects/meetings?properties=hs_meeting_title,hs_meeting_body,hs_meeting_start_time,hs_meeting_end_time,hs_meeting_outcome,hs_timestamp
```

Start and end times are separate properties from `hs_timestamp`. When creating a meeting, `hs_timestamp` is required, in ISO-8601 or epoch milliseconds.